**Briefing: Ownership and Default Installation in `anthropic_beta_plugin_marketplace`**

**Subject.** In the Anthropic Terraform provider, the `anthropic_beta_plugin_marketplace` data source returns these read-only attributes for a plugin marketplace: `created_at` (in RFC 3339 format), `default_installation_preference`, `id` (prefixed `marketplace_`), `last_sync_ended_at`, `last_sync_read_sha`, `name`, `owner`, `source` and `sync_status`. The `name` stays fixed for as long as the marketplace exists. This briefing concentrates on who owns a marketplace and which installation default applies.

**Who owns it.** A marketplace belongs to the organization or is one member's personal marketplace, and `owner` has a nested attribute for each case. Organization ownership is represented by `owner.organization`, under which no fields are listed. Personal ownership is represented by `owner.user`, where `user_id` gives the member's User ID.

**Which default applies.** `default_installation_preference` follows the same division. For an organization plugin marketplace, it is the organization-wide setting received by every Plugin in the marketplace that has no setting of its own. The named values are `required`, `auto_install`, `available` and `not_available`. For a member's personal plugin marketplace, the attribute is null.

**Unfamiliar values.** The four named preferences are not guaranteed to be the only strings returned, because a value that the API does not yet name is returned as stored. The same rule covers two other attributes, `source` (where the Plugins come from) and `sync_status` (the outcome of the most recent synchronization). A configuration that compares any of these three against a fixed list should allow for a string outside that list.